**Q: Everyone says "write detailed tool descriptions" for the Claude API, but what does a good one look like in practice?**

This `get_stock_price` definition is a strong model:

```json
{
  "name": "get_stock_price",
  "description": "Retrieves the current stock price for a given ticker symbol. The ticker symbol must be a valid symbol for a publicly traded company on a major US stock exchange like NYSE or NASDAQ. The tool will return the latest trade price in USD. It should be used when the user asks about the current or most recent price of a specific stock. It will not provide any other information about the stock or company.",
  "input_schema": {
    "type": "object",
    "properties": {
      "ticker": {
        "type": "string",
        "description": "The stock ticker symbol, e.g. AAPL for Apple Inc."
      }
    },
    "required": ["ticker"]
  }
}
```

Its five sentences cover the purpose, the input constraint (a valid symbol on a major US exchange), the return value (latest trade price in USD), when to call it, and what it won't supply. The `ticker` parameter also gets its own description, with AAPL as an example.